Before a cold email goes to a restaurant group, the owner of a commercial bakery wants a quick way to judge whether it sounds like a person wrote it. The outreach-composer skill in Anthropic's small-business plugin has a reference file called the Slop Test, which Claude is told to apply to every draft before the owner sees it. It opens with four fast checks:

1. Would the owner say this sentence out loud?
2. Could this go to a different company with two words changed?
3. Does it open with a compliment about their business?
4. Is there a phrase here the owner has never used?

A brochure-like sentence gets rewritten, an opening compliment gets deleted, and phrasing is compared with the never-uses list in the shared voice profile. A message that works for another company after two edits counts as a template.